**How serious was the error a subagent just hit?**

The session stream of a Claude Managed Agents (beta) multiagent session shows the severity of a thread's error through the event that follows. If the error is retryable, the thread reschedules and the client sees `session.thread_status_rescheduled`. If it is unrecoverable, the client sees `session.thread_status_terminated`, an event that archived threads and finished advisor consultations also emit. A thread beginning activity is signalled separately, by `session.thread_status_running`.